Cloud costs at an architecture firm are charged by department, and the simplest method is one bucket per tool. The firm has a floor-plan annotation helper and a proposal writer, each in a separate Claude workspace, and the developer wants their stored safety records to follow the same pattern.

Both workspaces use Enterprise Frontier Safeguards (EFS), which is in beta and requires customer-owned storage: a bucket in the firm's cloud account. On Claude Platform and on Claude Platform on AWS, each workspace can use its own bucket. The developer selects it in the Claude Console, under **Sealed Safety Data storage** on the workspace's Data retention page.

One case needs a conversation first. If the buckets are in Google Cloud Storage, the developer should talk to the firm's Anthropic account team before planning the layout, because Anthropic limits the number of buckets and workspaces.